Court filings, deadline mentions, and topics such as domestic violence, immigration status or criminal exposure are candidate triggers for flagging student work in Anthropic's legal-clinic plugin. The professor is asked which ones should apply if they chose either the formal review queue or the configurable flags supervision style. No style is presented as the correct one, because student experience, caseload and existing supervision habits differ from clinic to clinic. Both the position and the follow-up question come from the `/legal-clinic:cold-start-interview` setup skill.